**Q: What should a pre-launch security checklist say about connecting GitHub repositories to our agent?**

It should treat every mounted repository as part of the agent's trust boundary. In Claude Managed Agents (beta), a repository can carry skills, which are folders of instructions built around a `SKILL.md` file, in its root `.claude/skills` directory. The platform loads them when the session starts, with no review step, so whatever is written there becomes instructions to your agent.

Two checklist items follow from that:

1. Mount only repositories that you trust.
2. If a repository accepts outside contributions, read through its `.claude/skills` directory before you mount it.